Reid Robinson, Zapier's Lead Product Manager of AI, describes the company's approach as asking one question: "What would you do if you could run Claude in your sleep?" Anthropic's Claude Enterprise case study says this mindset led Zapier to sophisticated agent-based workflows in which Claude operates autonomously across multiple systems, handling everything from content generation to customer research.